Fallback logic between the direct Anthropic API and Amazon Bedrock was written in-house by engineers at Vapi, the enterprise voice agent platform, as were the architecture and observability of the same product. Claude supplies the intelligence layer, and all the rest is the Vapi team's work. That product is Composer, the AI agent through which Vapi users create and configure voice agents in natural-language conversation.